**The managed session's role in the chat-app quickstarts**

A managed session, in the Claude Managed Agents (beta) chat-app quickstarts, runs the agent loop server-side. The agent loop is the process in which Claude determines which tools to use for a message. The session holds the transcript, runs tools in a sandbox, and streams events. The chat framework covers the other half: it renders the chat surface, displaying the events that the session sends. This division applies to all three quickstarts, built with Vercel's Chat SDK, assistant-ui, and CopilotKit (AG-UI).